Labeling exported addresses is offline work, so a user onboarding an entity into TRES Finance gets a choice once the unidentified addresses are exported. One option, which Claude is told to offer, is to pause and come back after filling in the names. The other is to carry on right away and label contacts later, in which case onboarding jumps past the contact import to Step 8 (Rollup Rules). This choice sits at Step 6 of the `tres-onboarding` skill in the TRES Finance plugin for Claude Code.